No interviews are to happen until the protocol has been adjusted, once intake shows union coverage (the Weingarten flag) or a public employer (the Garrity flag). Research comes first, with primary sources cited and their currency verified. The Garrity work covers the 5th Amendment, the Garrity line of cases and any state analogs, while the Weingarten work covers the NLRA and state public-sector labor statutes. Claude receives these instructions from the internal-investigation skill of the employment-legal plugin in Anthropic's claude-for-legal GitHub repository.